`data/ca.crt` and `data/ca.key` hold the setup-created certificate authority (CA) on a Docker Compose install of a Claude Enterprise MCP tunnel. Removing them can't be undone and blocks server certificate renewal until setup passes, so run setup immediately:

```bash
sudo rm data/ca.crt data/ca.key
(
  printf 'Setup token: '; read -rs API_TOKEN; echo
  export API_TOKEN
  docker compose run --rm -T -e API_TOKEN setup </dev/null
)
```

A passing run ends with `init completed successfully`. Before deleting anything, compare the `setup` service and `.env` with the reference deployment; your own values, forward proxy lines and a `COMPOSE_PROJECT_NAME` line are the only allowed differences.